**What can I measure about my team's Claude Code use?**

*We're on the Claude Platform and my manager wants numbers on how each developer uses Claude Code. Is there something that reports this, and what's in it?*

The Claude Code Analytics API does this. It belongs to the Admin API and returns productivity metrics for Claude Code, broken out by day and by user. The reported metrics are:

* sessions
* lines of code
* commits
* pull requests
* tool acceptance
* estimated cost by model

That lets you see, for example, how many commits and pull requests one developer produced with Claude Code on a given day, along with an estimate of the cost split across the models used. You call it with a Console Admin API key, which an organization admin creates in the Claude Console.